Version 0.1.0-alpha.1 of the Anthropic Ruby SDK (anthropic-sdk-ruby), released on 2025-04-08, changed how the library handled names and parameters. Fields whose names collided with Ruby internals were renamed. Path params, the values placed into a request's URL path, were escaped. The release also supported query, header and body params that had identical names.